A small game studio runs a release assistant that pushes new builds to staging. Producers complain that once they ask for a deploy, they have to sit and wait for it to finish before they can get the patch announcement written. The developer's workaround was a second chat window just for writing tasks.

Async tools in Claude Managed Agents (beta) remove the need for the second window. A custom tool is one that the developer's own program runs. With async tools, that program can run a slow custom tool in the background and send the agent messages while the tool is still working. The producer asks for a deploy, the client starts it, and a follow-up such as "While that runs, draft the release note." goes to the same session. The agent can write the draft before the deploy ends, and the client sends the deploy's result when it is ready.